Launch day is near for a used-car listing writer. In the prototype, the Ruby endpoint that receives a seller's form first defines the AI worker (its model, instructions and tools) and then starts it, and it repeats both steps for each submission.

Claude Managed Agents is designed for a different split. An agent is a persistent resource, so in production `client.beta.agents.create` belongs in setup, not in the request path. It runs once, and its ID is stored. The recommended setup goes further and keeps the definition in version-controlled files synced with `ant apply`.

The endpoint keeps only the session call. Here `AGENT_ID` and `ENVIRONMENT_ID` are the app's own constants holding the stored IDs:

```ruby
session = client.beta.sessions.create(
  agent: AGENT_ID,
  environment_id: ENVIRONMENT_ID,
  async_tools: {type: "enabled"},
  title: "Listing draft"
)
```